**Sanity check on eval numbers for a Claude application**

The sanity check is an inspection of eval results that takes place before any number is reported or relied on. It applies wherever numbers from a Claude application's eval appear: in chat, in `metrics.md`, or in `report.html`. The test is that every metric on every row is present and plausible. When the person about to show the output spots a missing or implausible value, the right response is to stop and not present the results.